Copying entries from one allowlist to another looked harmless to a developer at a parking-payments startup, until a request to a partner's port 8443 was blocked. On her self-hosted Claude Managed Agents server, a hostname with no port means one thing in the MCP list and another in the egress list.

In `mcp.allowed_hostnames`, which names the MCP tool servers that the server can connect to, a bare hostname allows every port.

In `egress.allowed_hostnames`, which names the exact public hosts that sandboxes can reach through the egress gateway proxy, a bare entry such as `api.example.com` is narrower. It allows port 443 for `https` URLs and port 80 for `http` URLs. For the partner's port she needs an entry like `api.example.com:8443`, which allows that port alone. The egress list can be set only with `egress.gateway_enabled: true`.